During nightly deploys, a real-estate startup restarts the machines where its listing-research agent runs tools. After some restarts the agent's recent notes survive. After others they are gone and a stray folder remains on disk.

The difference is how the worker process stopped. In a Claude Managed Agents self-hosted environment, the SDK worker `EnvironmentWorker` (Python, TypeScript or Go) keeps a working copy of each memory store under `/mnt/memory/`. There are two ways to interrupt it mid-session:

- **Cancelled:** the worker skips the final sync, yet it still uploads changed files and removes the store directories.
- **Killed:** no teardown runs at all, so nothing further is uploaded and the directories stay behind.

The deploy script should cancel the worker. That means connecting SIGTERM to cancellation in the worker's code, sending SIGTERM, and waiting at least 30 seconds before a hard kill.